A graduate student keeps her simulation code and tools on a lab workstation. She has heard that Claude Code can serve a local environment like hers, and she wants to know which command does it and in which release it appeared.

The feature is Remote Control. Claude Code 2.1.51 added a subcommand for external builds that enables local environment serving for all users:

```bash
claude remote-control
```

She runs that subcommand to serve the workstation's local environment. The rollout had a further step a few releases later, when Claude Code 2.1.58 expanded Remote Control to more users. The two version numbers mark different things: 2.1.51 is where the `claude remote-control` subcommand arrived in external builds, and 2.1.58 is where Remote Control reached a wider group of users.